An ice-rink scheduling app gets almost no traffic in July, so its developer can't tell whether the empty monitoring dashboard means a broken trace connection to Claude or simply no users. His plan is to fire dummy prompts at the app and wait.

Claude Platform's OpenTelemetry export has a direct check. Each destination, meaning the saved OTLP endpoint and authentication settings for an observability platform, has a page in the Claude Console with a **Send test** button. Clicking it produces a message in the Console that says one of two things: the destination received the test span, or the delivery failed, with a description of how it failed.

After a success message, he should open the observability platform and search for a span named `anthropic.test`. Finding that span confirms that the test arrived there.